**One token, followed hop by hop**

Picture a self-hosted Claude Managed Agents server (access is requested through your Anthropic account team) whose model gateway accepts only short-lived tokens. Its settings have `inference.provider: gateway` and `supplier: oauth_exchange` in the `credentials` block. A token passes through four hops before a model call carries it.

*Hop 1: server to callback.* The server sends a `POST` to `inference.credentials.assertion.url`, an HTTP callback that you build. It proves its identity with whatever `assertion.auth` specifies: a client certificate (`type: mtls`, `cert_file`, `key_file`) or a bearer token read from a file (`type: bearer_file`, `token_file`). On Kubernetes, certificate files and any client secret live in the Secret named by `server.extensionFiles.secretName`, and `cert_file`, `key_file`, and `secret_file` point under `/run/cma-server/extension-files/`. The body holds `"version": 1`, `"purpose": "inference"`, `request_id`, `session` (`id`, `agent_id`, `environment_id`), and `principal` (`issuer`, `subject`), which describes whoever created the session. Unknown fields should be ignored.

*Hop 2: callback to server.* The answer has status `200`:

```json
{ "assertion": "<signed JWT>", "reuse": "session" }
```

An assertion is a signed statement, usually a JSON Web Token. `session`, the default, confines the token to the requesting session and suits a token naming one user. `deployment` lets sessions share the token, so it belongs only on a token that names your organization and no person.

*Hop 3: server to token endpoint.* The assertion is traded at `inference.credentials.exchange.token_url` for an access token.

*Hop 4: server to gateway.* The access token accompanies the model call. Whether hops 1 to 3 repeat depends on expiry information. If the endpoint's reply lacks `expires_in` and the token lacks an `exp` claim, the token is sent but never stored, and each model call triggers a request for a new one.